**Preprocessing in a RAG pipeline for Claude**

Preprocessing is the portion of a retrieval-augmented generation (RAG) pipeline that runs ahead of time, before any user submits a query. It covers three steps: chunking the source document, generating an embedding (a list of numbers) for each chunk, and storing the embeddings in a vector database. The pipeline then pauses and waits. The other three steps, which are embedding the query, searching for similar embeddings and building the prompt for Claude, begin only after a query arrives.